**Q: We release our Zoom Meeting SDK app for several kinds of Windows machines. I assume one set of Microsoft runtime DLLs, dropped in one place, covers all of them?**

It doesn't. The deployment guide in the Zoom plugin from Anthropic's knowledge-work-plugins repository says you must distribute the appropriate Microsoft Visual C++ runtime libraries with the app, and both the DLL set and the handling of folders depend on the architecture. For x64, remove `bin/aomhost` and copy the DLLs to the same directory as the SDK DLLs. For 32-bit x86, copy them to both `bin` and `bin/aomhost`. For ARM64, remove `bin/aomhost` and copy a much shorter list of eight DLLs, which includes `msvcp140_atomic_wait.dll`.